Everything downstream in a financial model is suspect when its balance sheet doesn't balance, that is, when Total Assets differ from Total Liabilities plus Equity in some period. On that reasoning, the balance check is placed ahead of other concerns in the audit-xls skill, which Anthropic provides on GitHub in anthropics/financial-services as part of the earnings-reviewer agent plugin.